Every Monday a language school emails its students a short practice dialogue. The PHP job behind it now gets the dialogue from `claude-opus-5-6`, and the remaining step is pulling the words out of `$message`.

A response in the Anthropic PHP SDK carries a collection of content blocks in `$message->content`. The blocks that hold text are instances of `Anthropic\Messages\TextBlock`, and their wording is in the `text` property. The job walks through the blocks, tests each with `instanceof`, and echoes the ones that match:

```php
use Anthropic\Messages\TextBlock;

foreach ($message->content as $block) {
    if ($block instanceof TextBlock) {
        echo $block->text . PHP_EOL;
    }
}
```

Here `$message` is the value returned by `$client->messages->create(...)`. The `instanceof` check means `$block->text` is read only on text blocks, and the `use` line lets the short name `TextBlock` refer to the SDK class.